**Q: Inclusive language in the brand-review skill of Anthropic's marketing plugin: anything on pronouns or idioms?**

A: Both are covered. The brand-review skill, which ships in the marketing plugin of Anthropic's knowledge-work-plugins repository, says to use gender-neutral language and specifies they/them for unknown individuals. On idioms, it says to avoid culturally specific ones that may not translate. A third point in the same inclusive language guidance is person-first language, which the skill says to use where appropriate, so it is not framed as a rule for every case. These points appear in the skill's terminology management guidance, alongside advice on ableist language and on the word "easy".